The Quality Management reference in the Zoom plugin (`quality-management.md`, in Anthropic's knowledge-work-plugins repository) counts 6 endpoint operations for the Zoom Quality Management API. Those operations use 5 path templates and fall under 2 tags, which are groupings of related operations. The Evaluations tag holds 3 operations and the Interactions tag holds the other 3. Every listed path starts with `/qm/`.